**Q: Claude's S3 upload fails with `chunked signing (<mode>) is not supported through the proxy`. How do I get it working?**

The client is signing the upload's chunks one by one, which Claude Tag's Agent Proxy can't sign for a federated AWS connection. Have Claude edit the profile in `~/.aws/config` in one of two ways. It can remove this line:

```
payload_signing_enabled = true
```

Or it can add this line to that profile, as the reason text suggests:

```
request_checksum_calculation = WHEN_REQUIRED
```

Then have Claude retry the upload. Either change makes the client send the upload in a form that Agent Proxy signs, so one is enough. If the upload still fails, contact Anthropic.